**Questions and answers for a Java and Go team on Amazon Bedrock**

*Are `bedrock-runtime` and `bedrock-mantle` two names for one thing?*

No, they are separate Amazon Bedrock endpoints. Models on `bedrock-mantle`, known as Claude in Amazon Bedrock, are reached with the Messages API at `/anthropic/v1/messages`, and responses stream over SSE. The `bedrock-runtime` endpoint offers `InvokeModel` and `Converse` and uses AWS event-stream encoding.

*How does our Go code get Bedrock support for `bedrock-runtime`?*

Add it from the Anthropic Go SDK:

```bash
go get github.com/anthropics/anthropic-sdk-go/bedrock
```

*What makes an Anthropic Java SDK client talk to Bedrock?*

The backend given to the client builder does. With the 2.x Java SDK and its Bedrock module installed, import `BedrockBackend` from `com.anthropic.bedrock.backends`, build the client, and name a Bedrock model ID in the request. This snippet targets Claude Opus 4.6:

```java
AnthropicClient client = AnthropicOkHttpClient.builder()
    .backend(BedrockBackend.fromEnv())
    .build();

MessageCreateParams params = MessageCreateParams.builder()
    .model("global.anthropic.claude-opus-4-6-v1")
    .maxTokens(1024L)
    .addUserMessage("Summarize what a build tool does.")
    .build();

Message response = client.messages().create(params);
```

*We want new Claude features as soon as possible. Is there an option besides Bedrock?*

Claude Platform on AWS is the alternative to consider. It is run by Anthropic, charges go through AWS Marketplace, and feature access is typically same-day. If you are on Bedrock today, a migration guide covers the transition.